The Commit Commands Plugin, Anthropic's Claude Code plugin for git workflows, requires Git to be installed and configured, and it must be used in a git repository that has a remote. Its `/commit-push-pr` command, which commits, pushes and opens a pull request, has two further requirements: the GitHub CLI (`gh`) must be installed and authenticated, and the repository must have a remote named `origin`.